**`max_tokens` on the advisor tool definition**

The `max_tokens` field on the advisor tool definition caps the advisor model's total output, thinking plus text, for each call. The advisor tool is in beta on the Claude Messages API and lets an executor model consult a stronger model mid-generation. This Python definition limits a `claude-opus-5-6` advisor to 2048 tokens per call:

```python
tools = [
    {
        "type": "advisor_20260301",
        "name": "advisor",
        "model": "claude-opus-5-6",
        "max_tokens": 2048,
    }
]
```

Managed Agents has no `max_tokens` option for its advisor.